**Why the lookup prompts disappeared**

Lucía, a marketing assistant, used to approve every search of her team's campaign boards. After an update, Claude looks things up there without asking, yet it still asks before creating a card. She wonders whether a setting broke.

This is expected in Claude Desktop on 3P, version 20.3155.0 or later. Claude uses some read-only MCP tools without asking the user in tasks, chats, and scheduled tasks in the Claude tab. Three conditions must all hold:

* The tool has no entry in the server's `toolPolicy`, the administrator's per-tool approval settings.
* The tool's server marks it as read-only.
* The server is a recognized one: certain Microsoft 365 servers, Google's own servers for Gmail, Calendar, Docs, Drive, Sheets, and Slides, or servers that certain other vendors, such as Asana or Notion, run themselves.

An administrator who wants the prompt back can set the tool to `"ask"`.